**A first-week user wonders:** "In the Python SDK for Claude Managed Agents I can send an interrupt event with or without a thread ID. Does leaving it off just default to the main agent?"

**Expert reply:** No. Without `session_thread_id`, `user.interrupt` reaches every non-archived thread in the multiagent session, the primary one included. Add the field when you mean a single thread. Here `subagent_thread_id` holds the ID of the thread to stop:

```python
# halts all non-archived threads
client.beta.sessions.events.send(session.id, events=[{"type": "user.interrupt"}])

# halts one thread
client.beta.sessions.events.send(
    session.id,
    events=[{"type": "user.interrupt", "session_thread_id": subagent_thread_id}],
)
```

If dynamic workflows are on, open runs and their threads are governed by their own interrupt rules. The SDK adds the `managed-agents-2026-04-01` beta header for these calls automatically.